Python and TypeScript let a loop read tool results before Claude receives them, but the Claude C# SDK's tool runner (beta) exposes nothing comparable. Control over a failure therefore lives in the tool's `Run` delegate:

```csharp
Run = async (toolUse, cancellationToken) =>
{
    try
    {
        return await CallExternalWeatherService(
            toolUse.Input["location"].GetString()!,
            cancellationToken
        );
    }
    catch (HttpRequestException ex)
    {
        throw new BetaToolError($"Weather service unavailable: {ex.Message}");
    }
},
```

Claude receives a `tool_result` flagged `is_error: true` whose content is the text passed to `BetaToolError`.